A safety-driven change should not wait for the next new conversation. If a team decides that Claude must stop using a tool, or must follow a revised instruction, sessions in progress need to hear about it as well. Editing `tools` or `system` directly would count as a history edit under preserved thinking, whose prefix check looks for changes ahead of each `thinking` block. The append-only route is to add a system message for the instruction, or a `tool_removal` block for the tool.